# Choosing tool settings for Claude Mythos 5.2: three branching questions

**1. Must the model produce structured data or call a particular tool?**

On Claude Mythos 5, code could force this with `tool_choice` set to `any` or `tool`. Claude Mythos 5.2 returns a 400 error for forced tool choice. The replacement depends on whether the organization uses customer-managed encryption keys (CMEK).

- *Without CMEK:* set `tool_choice` to `auto`, write an explicit instruction to call the tool, and mark the tools `strict: true`. JSON outputs are the alternative.
- *With CMEK:* Claude Mythos 5.2 offers neither strict tool use nor JSON outputs. Stay with `auto` and the instruction, and check the tool input in your own code.

```json
{
  "model": "claude-mythos-5-2",
  "tool_choice": {"type": "auto"}
}
```

**2. Does the agent operate a computer through `computer_20251124`?**

- *On Amazon Bedrock:* this earlier computer use tool is still accepted.
- *On every other platform:* Claude Mythos 5.2 answers it with a 400 error, and so does Claude Fable 5.2. Declare `computer_toolset_20260801` in its place. The agent loop needs updating for the toolset, so the change goes beyond a renamed type.

**3. Does the loop look for a tool call as soon as a response arrives?**

- *Yes:* add a check ahead of it. A Claude Mythos 5.2 response can carry `stop_reason: "refusal"`, and the code should handle that case and read `stop_details.category` before it reads the response content.
- *No, it checks `stop_reason` first:* confirm that `"refusal"` has its own branch and that the branch reads the category.